**What should the JSON look like when I add a user profile ID to a Claude call on Amazon Bedrock without Anthropic's SDK?**

It depends on the operation. The general rule on Amazon Bedrock is a top-level `user_profile_id` field in the request body, and `InvokeModel` follows it. These fragments omit the rest of the body.

`InvokeModel`:

```json
{"user_profile_id": "uprof_011CZkZCu8hGbp5mYRQgUmz9"}
```

`Converse` is the exception. There the field goes in the body's `additionalModelRequestFields` object:

```json
{"additionalModelRequestFields": {"user_profile_id": "uprof_011CZkZCu8hGbp5mYRQgUmz9"}}
```

In both cases the ID belongs in the body, because Amazon Bedrock doesn't read the `anthropic-user-profile-id` header. Omit the field from Claude Opus 4.1 requests, which can fail with a `400` when they carry it, and from batch inference jobs.